**`results.jsonl` came up short. Should I craft a command for only the missing cases?**

*I've always patched partial eval runs by hand so that finished cases aren't repeated.*

No hand-built command is needed in the `/claude-api hillclimb` loop. Re-launch the runner with the identical command. Its resume is idempotent at the level of (case, rep), meaning one case paired with one repetition, so it picks up where it stopped. Suppose the round should have 60 rows and `vN/results.jsonl` in the round's directory has 52: the relaunch continues from there toward 60. Afterward, confirm that the file holds the full cases × repetitions count and that `vN/summary.json` exists before regenerating the report.